The Analytics API gives organizations on a Claude Enterprise plan programmatic access to usage and engagement metrics, the same ones available in the analytics dashboard. It is meant for pulling analytics data into an organization's own dashboards or reporting tools. Before it can be used, the organization's Primary Owner has to enable it and create a key.